**Q: Zoom Windows Meeting SDK, levels 1 to 4. When do I use which?**

The SDK is a tree of singletons, and the singleton hierarchy guide in the Zoom plugin (anthropics/knowledge-work-plugins) ties each depth of that tree to a moment or purpose.

Level 1 is for app startup, before joining a meeting, with calls such as `CreateMeetingService()` and `CreateAuthService()`. Level 2 comes after joining and gives access to features, for example `meetingService->GetMeetingAudioController()`. Level 3 holds specialized sub-features, such as `boController->GetBOCreatorHelper()`, where "BO" refers to breakout rooms. Level 4, the maximum depth, is for batch or bulk operations, such as `boCreator->GetBatchCreateBOHelper()`.

Each level is reached from the one above it, so bulk room creation runs from the meeting service to the breakout controller, then the creator, then the batch helper.